Five default branches (draft the X, escalate, get more facts, watch and wait, something else) make up the next-steps decision tree that ends a worker classification analysis, and the lawyer chooses among them. The branches are only a starting point, so Claude is instructed to adapt them to the analysis it has just produced. The tree comes from `## Outputs` in the plugin's CLAUDE.md, and the instruction to end with it appears in the `worker-classification` skill of the employment-legal plugin in Anthropic's claude-for-legal GitHub repository.